If you need an animated walkthrough, chart, or explainer as an MP4 video, Claude can build it from content you supply. Should one number turn out to be wrong, or a word or the timing need adjusting, asking Claude to change that detail leaves everything else untouched. The artifact template for this is Motion, a beta limited to Team and Enterprise plans. Team plans get it enabled by default, whereas Enterprise plans keep it off until an owner enables it.